A new team member signs in to the Claude Console, opens the API keys page and finds no working button for making a key. Two explanations are possible. Their role might not permit creating a Developer API key for the Claude API, or an organization admin might have switched off key creation. In both situations the symptom is the same: **Create key** is either not shown or is disabled.